**Q: I'm new to support work and I spend ages wording my replies. A teammate said the Customer Support plugin for Claude adjusts its drafts depending on where the reply is going. True?**

Your teammate has it right. The Customer Support plugin in the Claude marketplace drafts professional responses that are tailored to two things: the situation and the channel. In other words, the draft takes account of what the customer's case involves and of the medium through which the reply will be delivered. To get one, use the `/draft-response` command, which writes customer-facing replies.